**When an edited comment on a Claude deck or design won't save**

If you reword an existing comment on a Claude Slides deck or a Claude Design design and press Return by itself, the change isn't saved. That single key is enough for posting new comments and replies, but an edit to a posted comment needs a modifier key. On Windows, hold Ctrl and press Enter. On a Mac, the shortcut that saves the edit is Cmd+Return.